**What the Rate Limits API is and who can call it**

The Rate Limits API belongs to the Claude Admin API. It lets code read the rate limits configured for an organization and for each of its workspaces, which is the same data that the Rate limits page in the Claude Console displays. The API also writes: a workspace's rate limits can be set and cleared through it.

Coverage at the organization level is narrower than the whole platform. The endpoint `/v1/organizations/rate_limits` reports the limits applied to the Messages API and its supporting resources. Other products, Claude Managed Agents among them, have limits that this endpoint leaves out.

Access depends first on the kind of account. Organizations on the claude.ai Team plan have no Admin API, so they have no Rate Limits API either. A company with a Claude Console organization can use the Admin API with that organization. An individual Claude Console account is unable to create an Admin API key until it sets up an organization on the Organization settings page at `platform.claude.com/settings/organization`.

Access depends second on the credential. Any of these is accepted:

- a Console Admin API key
- an access token carrying the `org:admin` scope
- a personal key or service account key scoped to the organization

A personal or service account key acts with the permissions of the user or service account that it belongs to. A key whose scope is one workspace is not accepted by these endpoints, and that includes workspace keys.